# How to set up a service account and its workspaces with the Anthropic TypeScript SDK

These steps use `client.organization` in the Anthropic TypeScript SDK. Variables such as `params` stand for each method's params object, whose fields depend on the method.

**1. Find or create the workspace.** Call `client.organization.workspaces.list({ ...params })`, a GET on /v1/organizations/workspaces that returns a `WorkspacesPage`. If the workspace is missing, `client.organization.workspaces.create({ ...params })` posts to the same path and returns a `Workspace`.

**2. Find or create the service account.** An organization service account has the type `ServiceAccount`. `client.organization.serviceAccounts.list({ ...params })` sends GET /v1/organizations/service_accounts and returns a `ServiceAccountsPageCursor`. To make a new one, use `create({ ...params })`, which sends POST /v1/organizations/service_accounts.

**3. Add the workspace membership and check it.**

```ts
await client.organization.serviceAccounts.workspaces.add(serviceAccountID, { ...addParams });
await client.organization.serviceAccounts.workspaces.list(serviceAccountID, { ...listParams });
```

Both calls use /v1/organizations/service_accounts/{service_account_id}/workspaces. The first is a POST returning `ServiceAccountWorkspaceMember`, and the second is a GET returning `ServiceAccountWorkspaceMembersPageCursor`.

**4. Read or edit the account later.** `retrieve(serviceAccountID)` is a GET on /v1/organizations/service_accounts/{service_account_id}, and `update(serviceAccountID, { ...params })` is a POST there. Each returns a `ServiceAccount`.

**5. Undo the setup.** To end one membership, call `client.organization.serviceAccounts.workspaces.remove(workspaceID, { ...params })`. Note that it starts with the workspace ID. It sends DELETE /v1/organizations/service_accounts/{service_account_id}/workspaces/{workspace_id} and returns `WorkspaceRemoveResponse`. For the account itself there is `archive(serviceAccountID)`, a POST to /v1/organizations/service_accounts/{service_account_id}/archive that returns the `ServiceAccount`; the service account methods include no delete.